**When a higher budget would revive the wrong turn**

Some turns must not continue, such as the one in which an agent began deleting files. If that turn ended only because the session hit its budget, a later increase or removal of the budget lets it carry on. On a self-hosted Claude Managed Agents server, you can rule this out without a new pause. Save the files from the session, since `/workspace` may be lost and there is no way back, and then archive the session.